**Before I share on my company's Claude Explore page: who sees my artifact, and what goes along when someone copies it?**

A company's Explore page only shows each person the artifacts they can already open. An artifact is something made by describing it to Claude, like a dashboard. Copying deserves more attention. If a coworker makes their own version of your artifact, their version may include the original's files and any saved data that the coworker can see. For that reason Anthropic, in its December 9, 2026 announcement of Explore, advises checking what's there before you share.